April 8, 2026 is the date on which Anthropic first shipped its command-line tool, the `ant` CLI. That initial release carried the version number 1.0.0, and the project lives in the repository anthropics/anthropic-cli. Four more feature releases appeared before the month ended: 1.1.0 on 2026-04-09, 1.2.0 on 2026-04-16, 1.3.0 on 2026-04-23 and 1.4.0 on 2026-04-28.